`export COMPOSE_FILE=docker-compose.yml:docker-compose.egress.yml` is an example of setting up the terminal for a Docker Compose restore of self-hosted Claude Managed Agents when the stack uses extra Compose files. The variable must list every file, including `docker-compose.yml` and any `docker-compose.override.yml`. A stack with a custom project name also needs that name exported as `COMPOSE_PROJECT_NAME`. Use this terminal for each `docker compose` command in the restore.